Getting from a behavior that a user wants prevented to a rule file on disk takes four stages: collecting information about the behavior, showing the user what was found, generating the rule files, and then creating those files and confirming the result. This sequence is the procedure written into the `/hookify` command of the hookify plugin, where the steps are titled "Gather Behavior Information", "Present Findings to User", "Generate Rule Files" and "Create Files and Confirm".